# Which request form fits your platform? Downloading skill version content

Download Skill Version Content, a beta endpoint of the Claude API, returns a skill version as a zip archive. There are example requests for four platforms. All four URLs end in `/v1/skills/$SKILL_ID/versions/$VERSION/content`, and they differ in host and credentials.

| If you use | Host | Authenticate with |
|---|---|---|
| Claude API | `api.anthropic.com` | API key as a Bearer token |
| Claude Platform on AWS | `aws-external-anthropic.$AWS_REGION.api.aws` | AWS SigV4 signing |
| Google Cloud (Anthropic managed) | `claude.googleapis.com` | gcloud access token as a Bearer token |
| Microsoft Foundry | `$ANTHROPIC_FOUNDRY_RESOURCE.services.ai.azure.com` | `api-key` header |

**If you are on Microsoft Foundry,** the key travels in an `api-key` header, and the path begins with `/anthropic`:

```bash
curl https://$ANTHROPIC_FOUNDRY_RESOURCE.services.ai.azure.com/anthropic/v1/skills/$SKILL_ID/versions/$VERSION/content \
    -H 'anthropic-version: 2026-10-21' \
    -H "api-key: $ANTHROPIC_FOUNDRY_API_KEY"
```

**If you are on Google Cloud (Anthropic managed),** the token comes from a gcloud command:

```bash
curl https://claude.googleapis.com/v1/projects/$ANTHROPIC_GOOGLE_CLOUD_PROJECT/locations/global/workspaces/$ANTHROPIC_GOOGLE_CLOUD_WORKSPACE_ID/invoke/v1/skills/$SKILL_ID/versions/$VERSION/content \
    -H 'anthropic-version: 2026-10-21' \
    -H "Authorization: Bearer $(gcloud auth application-default print-access-token)"
```

**If you have a workspace ID to supply,** its place depends on the cloud. The Google Cloud request above writes both the project and the workspace ID into the URL, in the prefix `/v1/projects/{project}/locations/global/workspaces/{workspace}/invoke/`. The Claude Platform on AWS example sends the workspace ID in the `anthropic-workspace-id` header. The examples for the Claude API and for Microsoft Foundry include no workspace ID.